**Client-side fallback on streams: where language makes no difference**

Client-side fallback is the beta middleware that lets a Claude SDK retry `stop_reason: "refusal"` on models you list. Its streaming behavior matches across Python, TypeScript, C#, Go, Java, PHP, and Ruby in two situations. A refusal that comes with a credit token, which the middleware forwards on the retry, is retried. A refusal that has no token and interrupts output already under way is returned to your code. The SDKs split on the remaining case, a tokenless refusal before any output.